**What to keep after a successful code exchange**

Five fields come back when a back end exchanges an authorization code in Sign in with Claude (beta), yet signing in depends on just one. The response includes `access_token`, `token_type` (`Bearer`), `expires_in` (for example, 3600) and `scope`, and the sign-in has no need for the access token. With `response` as the HTTP response in Python:

```python
response.raise_for_status()
# Validate the ID token before you use its claims
return response.json()["id_token"]
```

The field that carries the signed facts about the user, and that must pass validation first, is `id_token`.